**Q: My manager wants our organization's Academy enrollments pulled into a script. Which Anthropic Python SDK call returns them?**

Call `client.beta.organization.academy.enrollments.list(**params)`. This beta method of the Anthropic Python SDK sends GET /v1/organizations/academy/enrollments and returns `SyncPageCursor[BetaAcademyEnrollment]`, a cursor page in which each item is a `BetaAcademyEnrollment`. The method sits two levels below the organization namespace, first `academy` and then `enrollments`, and the URL follows the same order. It takes no positional ID argument, and `list` is the only method that the SDK provides for Academy enrollments.

```python
enrollments = client.beta.organization.academy.enrollments.list()
# SyncPageCursor[BetaAcademyEnrollment]
```